The Ashby plugin in the Claude marketplace has four action tools, meaning tools that add to or change recruiting data. Their names are `add_note_to_candidate`, `change_application_stage`, `consider_candidate_for_job` and `create_candidate`. These four appear at the end of the plugin's list of 16 tools.